**When the Zoom Video SDK UI Toolkit fits**

The Zoom Video SDK UI Toolkit, Zoom's ready-made video conferencing components for web apps, is recommended in five situations by the pre-built video UI guide of the Zoom plugin for Claude. The team needs video conferencing fast, in hours rather than weeks. It wants Zoom-like UI consistency. It lacks the resources to build a custom video UI. It needs standard features such as chat, share, participants and settings. Or it wants a framework-agnostic solution that works with React, Vue, Angular or vanilla JS.